# Two beta services beneath a Bedrock memory store in the Anthropic Go SDK

A Bedrock memory store holds memories, and the Anthropic Go SDK (anthropic-sdk-go) exposes the contents of a store through two beta services nested under `client.Beta.Bedrock.MemoryStores`. One service handles the memories themselves, and the other handles memory versions, which are versions of those memories.

The first service, `client.Beta.Bedrock.MemoryStores.Memories`, offers five methods: `New`, `Get`, `Update`, `List` and `Delete`. The second, `client.Beta.Bedrock.MemoryStores.MemoryVersions`, is narrower. Its three methods are `Get`, `List` and `Redact`, and it has no `New`, `Update` or `Delete`.

Both services can enumerate what a store contains, and both list methods take the store's ID and return a cursor-paginated result:

```go
// GET /v1/memory_stores/{memory_store_id}/memories
client.Beta.Bedrock.MemoryStores.Memories.List(ctx context.Context, memoryStoreID string, params anthropic.BetaBedrockMemoryStoreMemoryListParams) (*pagination.PageCursor[anthropic.BetaManagedAgentsMemoryListItemUnion], error)

// GET /v1/memory_stores/{memory_store_id}/memory_versions
client.Beta.Bedrock.MemoryStores.MemoryVersions.List(ctx context.Context, memoryStoreID string, params anthropic.BetaBedrockMemoryStoreMemoryVersionListParams) (*pagination.PageCursor[anthropic.BetaManagedAgentsBedrockMemoryVersion], error)
```

The element types in those two signatures illustrate a naming split that runs through both services. Results from `Memories` carry names without the word "Bedrock": `BetaManagedAgentsMemory`, `BetaManagedAgentsMemoryListItemUnion` and `BetaManagedAgentsDeletedMemory`. Results from `MemoryVersions` use `BetaManagedAgentsBedrockMemoryVersion`, which does include it. The split applies to return types only, since the parameter structs of both list methods begin with `BetaBedrockMemoryStore`.

A second difference shows in the pages themselves. A page from `Memories.List` holds `BetaManagedAgentsMemoryListItemUnion` elements, a type distinct from `BetaManagedAgentsMemory`. A page from `MemoryVersions.List` holds `BetaManagedAgentsBedrockMemoryVersion`, the one result type that the versions service uses.